Two tracing choices can be made at the moment an Anthropic PHP SDK client is constructed: which OpenTelemetry tracer provider it uses, and whether its traces record content. Suppose you have built a provider of your own in `$tracerProvider` and want content captured in the traces of your Claude API calls. Both choices go into one array, `tracerProvider` for the provider and `traces` with `contentMode` set to `content`, and that array is passed as the `openTelemetry` named argument.

```php
use Anthropic\Client;

$client = new Client(
    openTelemetry: [
        'tracerProvider' => $tracerProvider,
        'traces' => ['contentMode' => 'content'],
    ],
);
```